Clear and convincing evidence is the burden for showing that a patent is invalid, under *Microsoft Corp. v. i4i Ltd. P'ship*, 564 U.S. 91 (2011). A chart that makes out a prima facie invalidity case has not thereby proved it at trial. Both points are written into `/claim-chart`, the skill in Anthropic's claude-for-legal repository, whose guardrail "Invalidity burden on the chart" directs Claude to print the standard on any invalidity chart it drafts.